**Q: What is Genspark, and what's the idea behind it?**

A: Genspark is an all-in-one AI workspace for business. Its co-founder and CTO, Kay Zhu, built it on the belief that AI should free people to follow their heart. Anthropic's Problem Solvers page, which profiles founders building on Claude, says that he lives this belief at home: his teenage son is studying commercial dance instead of computer science, with Zhu's full support. Genspark is meant to make that freedom possible at scale. Zhu also believes that in a market moving this fast anyone can build, and the team is what makes the difference.